**"Run setup again" and the work left after it passes**

"Run setup again", the repair procedure for a Claude Enterprise MCP tunnel on Helm, Argo CD or Docker Compose, has a follow-up once setup passes. If setup interrupted an install or another procedure, go back and finish it. If setup interrupted nothing, check whether to switch to a certificate authority (CA) that setup added.